**Core message types in the Claude Agent SDK**

`SystemMessage`, `AssistantMessage`, `UserMessage`, `StreamEvent` and `ResultMessage` are the five core message types of the Claude Agent SDK, in both Python and TypeScript. The SDK yields them as a stream while the agent loop runs. That loop is the cycle in which Claude evaluates a prompt, calls tools and reads their results until the task is done. A message's type shows which stage of the loop produced it. Together the five cover the loop's full lifecycle, although `StreamEvent` is emitted only when partial messages are enabled.